A platform engineer has shut down an old deployment pipeline. The pipeline used to prove its identity to Anthropic through an outside identity provider, and she wants that path closed with one scripted call.

The Claude API's Archive Federation Rule endpoint, part of the beta organization API, does this. A workload identity federation rule binds an external OIDC identity to Anthropic and mints OAuth access tokens for it. To archive the rule, she sends:

```
POST /v1/organizations/federation_rules/{federation_rule_id}/archive
```

The path parameter `federation_rule_id` is a string holding the ID of the rule to archive, such as `fdrl_01SDCCSbTxrXDpWc1phhtcfK`. The request needs an OAuth access token with the `org:admin` scope, because Admin API keys are not accepted. Token exchange through the rule stops immediately, although tokens minted earlier stay valid until they expire.